**What's `terraform_data.first_external_id` doing in my plan for the Enterprise Frontier Safeguards bucket? Is it another AWS resource?**

It creates nothing in AWS. In Claude Platform's Enterprise Frontier Safeguards (EFS) Terraform setup file, it keeps the first apply's external ID in the Terraform state. That ID is built from `organization_id` and, if set, `user_profile_id`.

```hcl
resource "terraform_data" "first_external_id" {
  depends_on = [aws_s3_bucket.retention]

  input = local.external_id
  lifecycle {
    ignore_changes = [input]
  }
}
```

A precondition on the bucket policy compares the kept value with the current one. If a later apply uses a different `organization_id` or `user_profile_id`, it stops with nothing changed. The IAM role names are derived from those ids, so going ahead would rename the roles and cut off Anthropic's access to the bucket.